**My PDF is well below the Claude API page cap and I uploaded it with the Files API, so it can't be too large. Why is the request failing?**

It can still be too large. The page limit (600 per request, or 100 when the context window is under 1M tokens) is a ceiling, and staying under it doesn't guarantee success. Dense PDFs, meaning many small-font pages, complex tables, or heavy graphics, can fill the context window first. Requests with large PDFs can also fail short of the page limit even when the file is referenced through the Files API.

Try splitting the document into sections. For a large file, downsampling the embedded images can help as well, because each page is processed as an image.